Every afternoon Sofia, a platform engineer, clicks through dozens of confirmation dialogs in Claude Code. Most deserve a yes, but she never wants edits to production configuration files approved.

The PermissionRequest hook handles this. It fires when Claude would normally show a permission dialog, intercepting the moment just before the confirmation prompt appears, and lets a script decide whether to allow, deny, or still ask the user. Anthropic's December 11, 2025 hooks article suggests using it to auto-approve test commands run dozens of times per session, block write access to production configuration files, allow read operations on specific directories without prompts, and deny any command that matches a dangerous pattern. Sofia's script can allow the routine requests, deny writes to production configuration, and leave everything else to her as a normal prompt.